Priya maintains a payments library and has started handing bug reports to Claude in one running conversation, where each report becomes its own piece of work. She wants to know how that work reaches GitHub and what applies to its pull requests, and she assumes it is a separate system from the Claude Code she already uses in the cloud.

She is using Claude Projects, in public beta on Pro, Max, Ultra, Team, and Enterprise plans. A project starts a thread for each task, and every cloud thread is a Claude Code cloud session underneath. The GitHub access options and the auto-fix on pull requests that belong to Claude Code in the cloud are therefore part of how her cloud threads work, so that is the feature to read up on. The exception is a thread she lets Claude run on her own computer, which isn't a cloud session.